# Decision guide: how much detail to put in Claude for Government telemetry

Three settings on the Claude for Government **Config** page decide what the telemetry sent to your agency's OpenTelemetry collector contains.

**Do you need message or tool content?** Use **Telemetry content capture**, which applies to all products and captures nothing by default. Its categories are **Prompts**, **Claude's responses**, **Tool inputs**, **Tool results**, and **Full requests and responses**. Whatever you capture is delivered to your collector alone and never to Anthropic.

**Do you need to follow one request from event to event?** Turn on **Telemetry traces**. Traces tie the events of a single request together. The setting is in beta, is off by default, and covers all products, with Claude Desktop needing 1.22209.0 or later. A trace includes message and tool content only for the capture categories you selected.

**Do you need tool output?** The route depends on whether traces are on.

| Category selected | Traces off | Traces on |
| - | - | - |
| **Tool results** | Adds no tool output | Adds tool output |
| **Full requests and responses** | Can carry tool output | Can carry tool output |

**Do you need Claude Desktop's own event log?** **Application event level (Claude Desktop)** sends part of that log in addition to usage telemetry. The levels are **Off**, **Errors only**, **Warnings and errors**, **Informational**, and **Debug**, and the default is **Errors only**.

**Do you need conversation titles?** Two choices work together here. At **Informational** and **Debug**, application events also include each conversation's title, but the text of the title is sent only if **Prompts** is among the categories chosen in **Telemetry content capture**.